**A teammate says that once we send a schema with structured outputs on the Claude API, every single response will match it. Is that right?**

Not quite. Structured outputs make Claude's responses follow the schema you send in `output_config.format`, but in rare cases a response might not match it.

How you can spot this depends on the model. On models later than Claude 5.5, a stop reason, the value indicating why Claude stopped generating, can tell you when a response doesn't match. If you run one of those later models, have your code look at the stop reason before passing the JSON to the next step.